`version` is an optional Number argument of the `anthropic_beta_agent` data source, which reads a Claude Managed Agents agent through the Anthropic Terraform provider (public beta). It selects which version of the agent is returned. When `version` is left out, the data source returns the most recent version. Any value that is given must be at least 1.

```hcl
data "anthropic_beta_agent" "first" {
  agent_id = var.agent_id
  version  = 1
}
```